meeting-prep is a skill in the Endgame plugin for Claude that prepares a GTM (go-to-market) user for a meeting. The meeting types it covers are customer, prospect, partner, renewal, implementation and internal account meetings. It is meant to be used when the user asks to prep for a meeting, get a pre-read or identify attendees, among other requests.